**Handling `truncated` as an MCP Events client**

`truncated: true` always implies a possible gap in the Model Context Protocol Events extension (SEP-3415, created 2026-10-05). Clients SHOULD treat it that way, for example by fetching authoritative state again with tools if the missed events matter, and SHOULD persist the fresh cursor (the opaque stream position) that comes with it. One exception applies. For event types without replay support, `cursor` is always `null`, so no position exists for the server to have advanced past. There `truncated` SHOULD be `false`, and clients SHOULD ignore the field.